**Q: I'm assuming the opening part of the interview guide from Anthropic's job-post-builder skill is a full-page restatement of the job posting. Is that right?**

No, it is much shorter. In the interview guide that the job-post-builder skill (part of Anthropic's small-business plugin) recommends, the first section is the Role Summary, and it runs to one paragraph. Its readers are the interviewers, and its job is to remind them what the company is hiring for and why.

That paragraph should also state which stage of the hiring process the guide covers. The skill's reference gives a phone screen and a full loop as examples of such stages.